**Wait or troubleshoot? Judging a fresh Claude Managed Agents server**

Seconds after you launch self-hosted Claude Managed Agents with Docker Compose, a status of `degraded` means waiting briefly and asking again, as the first checks may not have finished. Troubleshooting is due in two cases: `degraded` doesn't clear, or the reply is `"status":"not_ready"`. The answer to look for is `"status":"ready"`. All of these come from the `/cma-server/readyz` endpoint on port 8400:

```bash
curl -s http://127.0.0.1:8400/cma-server/readyz
```